`/first-week-plan` is the command that runs an example skill from Claude Academy's HR tutorial. A skill is a saved set of instructions for one task, and this one drafts a new hire's first-week plan from the team's template. The HR team creates it by asking Claude to turn a successful plan request into a skill and then saving it. For the next hire, someone replaces the hiring manager's notes in the People team project and types `/first-week-plan` along with the new person's details.